An HTTP 400 status from `GET /v1/messages/batches/{message_batch_id}/results`, the Claude API call that streams Message Batch results, may come with one of three named codes. They are `organization_on_hold`, `cmek_key_disabled` and `claude_code_key_creator_not_member`, and they exist in addition to the general HTTP errors that every method can return. Since the three share a status, telling them apart means reading the response body, where the code is the value of `error.details.error_code`.